**Q: Medidata's connector for Claude can look up Rave EDC answers in the docs, right?**

Yes. That job belongs to Platform Help, one of the two tools in Medidata's MCP Connector for Claude. Platform Help allows users to query Medidata's platform documentation for answers about the company's products. Rave EDC is one of the products that the Claude marketplace listing names, along with Data Connect and Clinical Data Studio. The listing gives those three as examples ("products like Rave EDC, Data Connect, and Clinical Data Studio"), so they are not presented as the full range. The connector's other tool, Predictive Site Ranking, handles a different task, ranking clinical trial sites for Intelligent Trials customers.